**Could someone show a complete Ruby session call for Claude Managed Agents that has both a mounted GitHub repo and GitHub MCP access? I can't tell which secret goes where.**

Two secrets go in two places. The GitHub MCP credential sits in a vault (the store for MCP server credentials), which you attach with `vault_ids`. The token for the mounted repository is set on the resource entry as `authorization_token`. Assuming the agent, environment and vault already exist, the beta call is:

```ruby
session = client.beta.sessions.create(
  agent: agent.id,
  environment_id: environment.id,
  async_tools: {type: "enabled"},
  vault_ids: [vault.id],
  resources: [
    {
      type: "github_repository",
      url: "https://github.com/org/repo",
      mount_path: "/workspace/repo",
      authorization_token: "ghp_your_github_token"
    }
  ]
)
```

Reuse a stored agent ID here, and keep `client.beta.agents.create` out of the request path.